**`permissions.defaultMode` for Claude Desktop's Code tab**

`permissions.defaultMode` is a settings-file key that sets which permission mode, meaning how much Claude Code asks before acting, new local sessions begin in. A mode you select during a local session is remembered for that folder and outranks a `defaultMode` in the project's `.claude/` settings. Plan is the exception: choosing it affects only the current session. A `defaultMode` from `~/.claude/settings.json` or from managed settings can still determine how a new local session starts, so look at the mode before sending the first message.